Before her reps link Claude to the company CRM, a sales operations administrator named Ruth wants one question answered: what will Claude be able to reach once it is in there?

The link is made with a connector, the feature that gives Claude access to a tool such as a calendar, email, or CRM. In each connected tool, Claude works through the user's own account. Claude therefore has the same access that user has. When a rep connects his CRM account, Claude's access matches that rep's access, and the same rule applies to his email and calendar. Ruth can work out what Claude can reach for any rep by looking at what that rep's account can reach. Whether Claude asks before acting, for example before changing a record, depends on the user's permission setting.